**Presumably the dsar-response skill trims out the weaker exemptions so that I only see the strong ones?**

No. The dsar-response skill in the privacy-legal plugin of Anthropic's claude-for-legal repository tells Claude not to narrow the exemption list for a Data Subject Access Request on a subjective call. Claude is to propose exemptions wherever a good-faith basis exists and flag the uncertain ones, and the attorney narrows the list before the response goes out. The skill's reasoning is "Prefer the recoverable error." Dropping an exemption that later proves applicable is costly, since once material is disclosed the exemption is functionally gone. Over-asserting a plausible exemption, by contrast, can be corrected by the attorney in review.